**A loop that quits at every idle event quits too early (Rust)**

Breaking on all idle events is a bug in a Claude Managed Agents (beta) client, because one kind of idle calls for continued reading. The exit test has two parts. A terminated session always ends the loop, and an idle session ends it unless the stop reason's kind is `"requires_action"`. In Rust, the events are `SessionStatusTerminated` and `SessionStatusIdle`, and the kind comes from `idle.stop_reason.kind()`.

```rust
// Event = BetaManagedAgentsStreamSessionEvents
while let Some(event) = stream.try_next().await? {
    match event {
        Event::SessionStatusIdle(idle) if idle.stop_reason.kind() != "requires_action" => break,
        Event::SessionStatusTerminated(_) => break,
        _ => {}
    }
}
```